Consultant Rafael has finished a contract and no longer wants Claude tied to that client's issue tracker. He opened a chat, selected **+** in the message box, flipped the tracker's switch off, and considers the job done.

It isn't done yet. The link between Claude and the tracker is a connector, and turning off a connector's toggle in a conversation does not disconnect it. The connector stays connected: Claude is still signed in to the service on Rafael's account, and he could turn the toggle back on later. That suits a temporary pause. To sign Claude out of the service entirely, he must disconnect the connector. Everything about a connector he has added is on its own page, so he goes to https://claude.ai/customize/connectors/yours, selects the tracker's connector, and disconnects it.